A first-year chemistry teacher opts for a short preview of his lesson and then has a doubt. Is the fast version just a guess, with the real standards work postponed until later?

Anthropic's `k12-lesson-plan-creation` skill rules that out. Its quick draft must be built on Steps 2 and 3, never in place of them. Before sketching anything, Claude is to run Step 2, grounding in standards, in full, making every call to the Learning Commons Knowledge Graph connector exactly as written. Step 3, building the lesson, also comes before the sketch.

The skill calls a draft sketched without Step 2 grounding a critical failure, the same failure as skipping the Knowledge Graph on the full build. What the draft leaves out is the files. It is chat text only, and the documents are made at Step 5 once the teacher approves.